Claude Code's managed settings govern Cowork (local mode) tasks in Claude Desktop as well as terminal sessions, because Cowork runs Claude Code on the member's computer. A Cowork task reads them only from that computer: a `managed-settings.json` file or a Claude Code policy installed by a device management tool. Server-managed settings, which an Owner delivers from claude.ai, never reach Cowork tasks, so the local file or policy must stay on every computer even when the same keys come from claude.ai. `cleanupPeriodDays` is handled differently, since Claude Desktop reads it. Setting `requireCoworkFullVmSandbox` to `true` in the Claude Desktop policy stops the other settings from applying.